**Binder Gauntlet found several protease sites in my helical binder, so it's predicting that the protein will get cut up in serum. Have I understood that properly?**

No, the count is not a prediction. The developability reference of Anthropic's Binder Gauntlet skill points out that hyperstable helical bundles resist proteolysis in practice, so it treats the sites as a flag list for the lab's protease/serum assay. It counts canonical sites for trypsin (K/R not before P), chymotrypsin (F/W/Y/L), Asp-N (before D) and Glu-C (after E). A site is counted only if DSSP, the secondary-structure assignment tool, places it in loop/coil and its relative solvent-accessible surface area (SASA) is above 30%.